**When a gateway rejects both of Claude Code's thinking retries**

After a `400` or `422` it can't identify, Claude Code may resend the request unchanged and then without thinking blocks from earlier turns. If the LLM gateway refuses both, a different retry of that request, for instance the one without tool search, may still be sent. When none is, the earlier thinking blocks return in subsequent requests, and the developer reads the original error with this text beneath it:

```text
If other sessions work and this one keeps failing, start a new session
```